**Which installation preference an accepted library item received**

A skill or plugin accepted into the organization library can be given the preference "available", "auto_install" or "required", and groups can be picked to receive it at that preference. Denials carry neither a preference nor groups. An update to an existing entry that was accepted with no preference also has none recorded, and the group list stays empty if no groups were chosen. In Anthropic's Compliance API feed, `GET /v1/compliance/activities`, the `org_library_submission_resolved` record stores the groups in `installation_preference_group_ids` and the preference in `installation_preference`.